Imagine a Claude Enterprise script that reads active-user summaries, reads token costs, and then calls the Admin API's invites endpoints. The first step uses the Claude Enterprise Analytics API and the second uses the Usage and Cost Analytics API, and a single scope covers both. The third step falls outside it, because Admin API endpoints like members and invites require other scopes on an Enterprise Admin API key. The scope shared by the first two steps is `read:analytics`.